**Two call blocks, one reply: `tool_use` and `server_tool_use`**

`tool_use` and `server_tool_use` can both appear in a Claude API response that uses the tool search tool, which lets Claude 4.5 and later models load tools on demand. The `tool_use` block, with an ID like `toolu_01XYZ789`, calls a tool Claude discovered. The developer runs that tool and sends back a `tool_result`, the same as in standard tool use. The `server_tool_use` block, with an ID like `srvtoolu_01ABC123`, is the search, and Anthropic's servers have already run it. It must never receive a `tool_result`.

```json
{
  "type": "tool_use",
  "id": "toolu_01XYZ789",
  "name": "get_weather",
  "input": { "location": "San Francisco", "unit": "fahrenheit" }
}
```